# How Thinking Control Changed Across the Claude Opus Line

Extended thinking is reasoning that a Claude model performs before it writes its answer. The Claude API controls it through the `thinking` parameter, and the rules depend on the model version. Reading the Opus line from oldest to newest shows each change.

**Older models.** Thinking is requested with a fixed token allowance: `thinking: {type: "enabled", budget_tokens: N}`. The value of `N` must be at least 1024 and smaller than `max_tokens`.

**Opus 4.6.** Adaptive thinking, written `{"type": "adaptive"}` with no token count, is the mode to use from this version on. The `budget_tokens` field is deprecated here, as it is on Sonnet 4.6.

**Opus 4.7 and Opus 4.8.** The budget field is removed, and sending it produces a 400. A request without `thinking` gets no thinking.

**Claude Opus 5.** The same request without `thinking` runs adaptively. Switching thinking off requires `{"type": "disabled"}`, which is accepted when effort is `high` or lower and returns a 400 at `xhigh` or `max`. Effort is the depth setting in `output_config.effort`, and its default on this model is `high`.

**Claude Opus 5.5 and Claude Opus 5.6.** The off switch is gone: `{"type": "disabled"}` returns a 400 at every effort level. Default effort is `medium`, one level below Claude Opus 5.

Other families follow the same path for budgets. Fable and Mythos 5/5.1/5.2 and Sonnet 4.6+ should use adaptive thinking, and `budget_tokens` is removed on Fable and Mythos 5/5.1/5.2 and on Sonnet 5+, with a 400 if it is sent.